**My wrapper script aborted because the preserved-thinking self-test exited with status 1. Can I ignore the exit code and continue to the replays?**

Check the output first. `drop_block_probe.py` prints `NOT WIRED` and exits 1 when its edited replay comes back with no drop. That request had its first user message rewritten on purpose, so a working check would have rejected the thinking block that followed. Getting no drop means the preserved-thinking check is not running for that request, and any number you collect afterwards would be meaningless. Stop there, record the honest and edited responses in your report, find out why the check is inactive, and rerun the self-test before paying for further replays.